**400 error after removing an old screenshot from computer use history. Why?**

If your model has preserved thinking, this is a probable cause. Removing a screenshot makes every thinking block that comes after it in the existing history invalid, and the Claude API can answer a request containing those blocks with a 400 error.

The preferred way to shorten history on such models is on-demand compaction, currently in beta. When compaction isn't an option, pruning is still possible with two precautions: remove several screenshots at a time rather than one per turn, and drop the thinking blocks that became invalid. Expect a tradeoff. The model carries on without the reasoning those blocks held, and that can cost more output tokens.